**Write access in the Statsig connector for Claude**

The Statsig connector for Claude can go beyond reading a Statsig project when it has write access. In that case it can create resources and make authorized configuration changes. The limits stated on its Claude marketplace listing remain in force: project permissions apply, the project's review requirements apply, and both updates and sensitive operations require confirmation.